**The saas-msa-review skill in the Commercial Counsel plugin**

Anthropic's GitHub repository anthropics/claude-for-legal contains a plugin called commercial-legal, also named the Commercial Counsel plugin, for in-house commercial contracts work. One of its skills, saas-msa-review, is a reference for reviewing SaaS (software-as-a-service) subscription agreements. It concentrates on five kinds of term: auto-renewal mechanics, price escalation, data portability, uptime SLAs (service-level agreements) and subprocessor rights.

Users do not call the skill themselves. Its front matter includes these lines:

```yaml
name: saas-msa-review
user-invocable: false
```

The `/commercial-legal:review` command loads it when a SaaS or subscription agreement is detected.

The skill explains why subscriptions deserve separate treatment. It holds that a SaaS agreement carries a different risk profile from a one-time vendor contract, for three reasons: "The dollars compound over renewals, the data accumulates, and the switching cost grows every month."

A review has two layers. The base is the team's standard playbook check, drawn from the config file at `~/.claude/plugins/config/claude-for-legal/commercial-legal/CLAUDE.md`, which the skill tells Claude to read first. The general playbook for the side the company is on (selling or purchasing) covers liability, indemnity, termination and governing law, and it applies in full, so Claude is told to run every standard check from the vendor-agreement-review skill. The second layer is a SaaS-specific overlay on the terms that bite hardest in subscription deals. The overlay is added to the standard check and does not replace it.